**I deleted a chunk of my Claude Code prompt with `Ctrl+U`, then deleted something else. Can I get either piece back?**

Yes. `Ctrl+Y` pastes the text you most recently removed with a word or line deletion shortcut, such as `Ctrl+K`, `Ctrl+U`, or `Ctrl+W`. That recovers your second deletion, provided you made it with one of those shortcuts.

To reach the earlier piece, press `Alt+Y` after `Ctrl+Y`. It cycles through previously deleted text, so you can step to the chunk you want. The order matters: paste with `Ctrl+Y` first, then cycle. On macOS, `Alt+Y` works only once your terminal is configured to treat the Option key as Meta.